The content checklist of the earnings-analysis skill, kept in best-practices.md in Anthropic's earnings-reviewer plugin (anthropics/financial-services), lists the metrics an earnings update must cover. All key metrics, such as revenue, earnings per share (EPS) and margins, are discussed with year-over-year (YoY) comparisons, and quarter-over-quarter (QoQ) comparisons are included where relevant. The checklist further calls for segment, geographic or product breakdowns and for analysis of operating metrics such as customers, average revenue per user (ARPU) and units.